**Truncated MCP tool input plus a refusal, though fallback is enabled**

*I stream an agent on the Claude API with server-side fallback (beta). Does fallback not work with MCP tools?*

Tools aren't the obstacle: a fallback model can call them just as the requested model can. You hit a timing rule. When a refusal lands in a stream while a tool-use block is still open, it isn't retried, whether the block is for a client tool, a server tool or an MCP tool. The refusal comes back to you, and the open block's input can be cut off, which explains the truncation.

That refusal may still include a token for a retry you make yourself. A non-streaming request without a schema is retried at this same point.